`disableBundledSkills` is a Claude Code setting that hides three kinds of things from the model: bundled skills, workflows and built-in slash commands. It was added in version 2.1.169. An environment variable, `CLAUDE_CODE_DISABLE_BUNDLED_SKILLS`, arrived in the same release and serves the same purpose, so the behavior is available either through settings or through the environment.